**Replacing a wiki page of plugin rules**

Fatima keeps a wiki page telling developers at her media company where they may get Claude Code plugins, which sources to avoid, and whom to ask before trusting one. Few people read it.

Claude Code has four plugin marketplace keys that turn those notes into policy:

- `strictKnownMarketplaces` controls which marketplace sources users can add and install plugins from.
- `blockedMarketplaces` is a blocklist of marketplace sources, suited to her "avoid these" list.
- `pluginSuggestionMarketplaces` names the marketplaces whose plugins Claude Code may suggest to users in the terminal.
- `pluginTrustMessage` appends a custom message to the plugin trust warning, so her "ask the platform team first" note can appear there.

All four are managed-only. Fatima must deploy them through a managed source, the organization's own settings such as `managed-settings.json`, because Claude Code gives them no effect in user or project settings files.